**Swapping a channel ID is not a move**

A team migrates its discussions to a new Slack channel and considers updating `channel_id` in the Terraform block it already has. If deletion protection is off, applying that edit takes the first channel out of Claude Tag, and the channel's sessions and memory are deleted with no undo. This is called a channel replacement, and it follows from changing `slack` on an `anthropic_beta_claude_tag_slack_channel` resource to another channel. The resource uses the Claude Tag API, a beta available only to Claude Enterprise organizations.